# Worked example: when can a deprecated MCP feature be removed?

This example applies SEP-2596 (created 2026-04-17, status Final), the Model Context Protocol (MCP) feature lifecycle policy, to two hypothetical features, A and B. Both deprecation SEPs specify a twelve-month minimum deprecation window, meaning the months a feature MUST remain Deprecated before it is eligible for removal. Twelve is the normal floor; only expedited removal for an active security risk can go lower, and never below ninety days.

| Month | Event | State of A and B |
| - | - | - |
| 0 | A's deprecation SEP reaches Final | Neither is Deprecated |
| 2 | B's deprecation SEP reaches Final | Neither is Deprecated |
| 4 | Revision X, carrying both changes, is released as Current | Both Deprecated |
| 12 | Revision Y is released as Current | Both Deprecated, not removable |
| 16 | The window elapses | Both Deprecated |
| 19 | Revision Z is released as Current | Both eligible for removal |

At months 0 and 2 the deprecations are merely scheduled. The edits land in `schema/draft/` and `docs/specification/draft/`, and the state change waits for the revision that carries them to become Current.

The clock therefore starts at month 4 for both features. Revision Y arrives twelve months after A's SEP reached Final, but that date does not count, and only eight months of the window have passed.

The **earliest removal** is the first revision released as Current on or after the window elapses. Nothing is released at month 16, so the answer is revision Z. A and B share that answer although their SEPs landed two months apart, which is the purpose of tying the clock to the revision release.

Eligibility does not force removal. A feature may stay Deprecated much longer than its window.